Each Friday, a lead developer at a language school emails her interns a reminder to go easy on testing. Their experimental pronunciation-quiz agent and the school's live enrollment chatbot both run in the Claude Console organization linked to the school's Claude Team plan, and one runaway test could use up the month's included API credits.

Her worry is sound. All usage of the covered products (the Claude API, Claude Managed Agents, the Claude Agent SDK, and the Console playground) in the linked organization draws from the same balance. What the interns spend is no longer there for the chatbot.

A workspace spend limit replaces the Friday email. She gives the quiz project its own workspace in the organization and sets that workspace's spend limit, which caps what the project can spend. The same approach applies to organizations linked to Max or Ultra plans.